To manage rules and contact points in Grafana from Claude Code, a user relies on Alerting tools; to create an incident and track its activity, on Incidents tools. Seeing schedules and shifts comes from OnCall tools, deep links come from Navigation tools, and tag management along with create, read, update and delete (CRUD) operations comes from Annotations tools. These five categories are among those in the Grafana (self-hosted) plugin.